Halfway through a setup form, the developer of a ski-resort guest assistant sees two storage choices. The resort provided one Google Cloud Storage bucket, so he considers picking it for the first and his own company's bucket for the second.

The resort's bucket belongs in both. A workspace on Claude Platform that uses Enterprise Frontier Safeguards (EFS) and is linked to a customer takes that customer's registered bucket for each of its two storage settings. In the Claude Console's **Create workspace** dialog, he selects the bucket twice. With the Admin API, he puts it in `safeguards_storage` and again in `transcripts_storage`. Amazon S3 buckets work the same way.

From its first successful attach, the bucket is tied to his Anthropic organization. During the beta, he should speak with his Anthropic account team before attaching, because the attach can affect whether Transcripts and Safety Cases arrive in his organization's buckets, including his own.